**Same tracing status on AWS, Google Cloud, Microsoft and the Claude API**

An application might call Claude through Microsoft Foundry, through Claude Platform on AWS, through Amazon Bedrock or Amazon Bedrock (bedrock-runtime), through Claude Models on Google Cloud in either its Google managed or its Anthropic managed form, or directly on the Claude API. On any of these, getting a span for each SDK request and each tool use run by the tool runner is a stable capability rather than a beta. That capability is OpenTelemetry tracing with the Anthropic SDK.